Kenji is writing a thin HTTP client for his agency's internal admin dashboard, and one of its calls changes a member's role in their Anthropic organization. Reviewing his header list, he wonders whether there is a version header he can include and what value to give it.

For the Claude API's beta Update User endpoint, `POST /v1/organizations/users/{user_id}`, the `anthropic-version` header is an optional string. Anthropic's example request for this endpoint sends it with the value `2026-10-21`, next to the content type and authorization headers:

```bash
curl https://api.anthropic.com/v1/organizations/users/$USER_ID \
    -H 'Content-Type: application/json' \
    -H 'anthropic-version: 2026-10-21' \
    -H "Authorization: Bearer $ANTHROPIC_API_KEY" \
    -d '{"role": "user"}'
```

Kenji can follow that example and add `anthropic-version: 2026-10-21` to his client's request for this call.